One deletion and one swap clear two frequent 400s on Opus 4.7, Opus 4.8, Fable 5/5.1/5.2, Claude Opus 5, Claude Opus 5.5, Claude Sonnet 5.6 and Claude Opus 5.6. The deletion covers sampling: `temperature`, `top_p` and `top_k` are removed on these models and must come out of the Claude API request, although a default value can still pass on Claude Sonnet 5.6 before API version `2026-10-21`. The swap covers token-budgeted thinking: `thinking: {type: "enabled", budget_tokens: N}` is gone, and it becomes `thinking: {type: "adaptive"}`.